**What's the best way to phrase a request to Claude Tag?**

*I usually paste something into Slack and write "look at this." The answers wander. Do I need to list every step?*

You don't have to list steps; you have to name the result. "Look at this" describes an activity, gives Claude nothing to verify, and invites an open-ended report. Compare it with "post the project status and tag me when it's up," which has an end state Claude can check: either the status is posted and you're tagged, or not. When you write a Claude Tag task, put that verifiable outcome in the very first sentence, say what you want done, and let Claude work out how to get there.